**Q: I administer Workforce Identity sign-in for our Claude Code users. Anything I need to do before rolling out 2.1.345?**

Yes, one step, and the order matters. The notes for Claude Code 2.1.345 (December 10, 2026) told Workforce Identity admins to register the redirect address that ends in `/gateway-sign-in/callback` with their identity provider before people update. Anyone who updates while that address is unregistered can't sign in. So add the address at the identity provider first, then let the update go out. If users have already updated and report sign-in failures, check whether the `/gateway-sign-in/callback` address has been registered.